# Decision guide: where a Claude Code key has to live

Some Claude Code keys take effect only from particular locations. These three cases are easy to get wrong.

**You want an executable to compute the organization's policy.** Use `policyHelper` with its fields `policyHelper.path`, `policyHelper.timeoutMs` and `policyHelper.refreshIntervalMs`. Their scope is Managed, meaning settings that the organization deploys. Put them in the macOS plist, the Windows HKLM registry, or the managed settings file; Claude Code reads the fields wherever it reads `policyHelper`.

**You want Claude Code on WSL to follow Windows policy.** Set `wslInheritsWindowsSettings` to `true` in an admin-controlled Windows source. Only two qualify: the HKLM registry key, and a managed settings file or drop-in under `C:\Program Files\ClaudeCode\`. Both need Windows admin to write. Once the key is on, HKLM and the Windows managed settings file outrank `/etc/claude-code` and the per-user HKCU registry.

**You want Claude Code to connect to a running IDE from an external terminal.** Save `autoConnectIde` in `~/.claude.json`. It is a global config key, and Claude Code ignores global config keys in every other place, including `settings.json`. Most of them are written by Claude Code or `/config`, though editing by hand is fine. Outside a VS Code or JetBrains terminal, `/config` lists this one as **Auto-connect to IDE (external terminal)**. For a one-session change, on or off, `CLAUDE_CODE_AUTO_CONNECT_IDE` wins over the saved value.

| Key | Location |
| :- | :- |
| `policyHelper` fields | plist, HKLM, managed settings file |
| `wslInheritsWindowsSettings` | HKLM, `C:\Program Files\ClaudeCode\` |
| `autoConnectIde` | `~/.claude.json` |